# Change review: unblocking Claude Desktop's virtual machine on Windows

**Proposed change**

> 1. Add the VM group to Log on as a service in each laptop's local security policy.
> 2. Alternatively, edit one GPO from any admin computer and search for "Virtual Machines".
> 3. Enable Hyper-V on all laptops.
> 4. For Intune devices, enter `S-1-5-83-0`.

**Background.** Claude Desktop's virtual machine runs under an account in the built-in group `NT VIRTUAL MACHINE\Virtual Machines`, SID `S-1-5-83-0`. The group requires the **Log on as a service** user right. A Group Policy that defines the right swaps in its own account list on every device, so the virtual machine fails to start when that list omits the group or when a policy names it under **Deny log on as a service**.

**Item 1: reject.** Group Policy overwrites local edits. Change the policy that sets the right.

**Item 2: revise.** Every Group Policy Object that defines the right for these devices needs the group, and any deny entry for it must go. Work in the Group Policy Management console on a Windows computer with Hyper-V enabled, because a computer lacking Windows virtualization features can't resolve the name. In **Add User or Group**, enter the full name instead of searching.

**Item 3: drop.** Devices that run Claude Desktop don't need Hyper-V. Only the computer used for the edit does.

**Item 4: fix the value.** For Intune or another MDM, the setting is `UserRights/LogOnAsService` in Microsoft's UserRights Policy CSP, and the SID takes a leading asterisk: `*S-1-5-83-0`. Microsoft lists the setting for Windows 11, version 22H2 with KB5053657 and later, and for version 24H2 and later.